**A chat changes cost code midway through the month**

A member tags a chat with `cost_code` = `CC-4410`, uses it for two weeks, then switches it to another value. The first two weeks remain under `CC-4410`. Moving the chat into or out of a claude.ai project likewise leaves prior usage with its value, except for some older usage after a move. Eligible Claude Enterprise organizations see this behavior in beta Usage and Cost Analytics API reports with chat and session tags.